`[agent] kickoff` in the log of the claude-quickstarts Slack × Claude Managed Agents bridge, followed by no reply in Slack, narrows the problem to the return path. Check ngrok's log for `/managed-agents/webhook` POSTs. None at all means an Anthropic workspace mismatch or an endpoint that was not saved. A 401 means `ANTHROPIC_WEBHOOK_SIGNING_KEY` does not match. If the log shows `chat.postMessage failed`, then `invalid_auth` means `SLACK_BOT_TOKEN` is wrong (check for an `xapp-` token), and `missing_scope` means `chat:write` is missing.